**`ledger-reader`**

`ledger-reader` is one of three isolation tiers in the Month-End Closer managed-agent template, found in Anthropic's anthropics/financial-services repository on GitHub. It is the tier that touches untrusted documents, which for this template means supporting invoices and vendor statements. Its toolset is limited to `Read` and `Grep`, so it holds neither `Write` nor `Edit`. It also has no connectors.